Priya, a backend developer, starts Claude Code on Amazon Bedrock one morning and learns that her account can't invoke the default model. She messages her AWS administrator, who turns the model back on. She restarts straight away and still doesn't get it.

What she is seeing is a remembered model refusal. At startup, Claude Code checks whether the account can use the models it plans to run. When those startup model checks find one that the account can't invoke, Claude Code can remember that refusal on the same machine for up to a day.

Priya doesn't have to wait a full day. Because her administrator re-enabled a current default model, she can use it again by starting Claude Code at least ten minutes after the last check.